**zoom_events_vod_channels:write and zoom_events_vod_channels:write:admin**

Both of these classic Zoom OAuth scopes are described as "View and manage on-demand video channels" and apply to VOD (on-demand video) channels in Zoom Events. The Zoom plugin's scopes reference in anthropics/knowledge-work-plugins lists six APIs under `zoom_events_vod_channels:write` and the same six under `zoom_events_vod_channels:write:admin`: Create VOD channel, Update VOD channel, Delete VOD Channel, Add VOD channel videos, Delete VOD channel video, and VOD channel actions.